**Pointing Claude Desktop at a Docker container with no SSH port**

Ravi teaches embedded programming and keeps his course tools in a Docker container named `devbox` on `build.example.com`, under the user `dev`. He wants Claude Code working inside that container, which publishes no SSH port.

An SSH session in Claude Desktop can do this through a `ProxyCommand`. Ravi adds this entry to `~/.ssh/config`:

```text
Host devbox-container
  User dev
  ProxyCommand ssh build.example.com docker exec -i devbox /usr/sbin/sshd -i
```

The entry starts an SSH server in the container for each connection. The container needs the OpenSSH server and a host key that persists across image rebuilds, and any entry for `build.example.com` must be free of `RemoteCommand` and `RequestTTY`.

Ravi runs `ssh devbox-container` in a terminal on his computer and fixes whatever it reports. When it opens a shell in the container without a prompt, he enters `devbox-container` in Desktop's **SSH host** field.